**Briefing: learnings, support features and hooks in Automation Anywhere Code**

*Subject.* Automation Anywhere Code is a plugin in the Claude marketplace for Automation Anywhere solutions. This briefing covers the parts of it that surround the building work.

*Support features.* According to its listing, the plugin comes with guided onboarding, a build playbook and a learnings log that is described as self-improving.

*The improve skill.* Learning from experience has a dedicated skill, named improve. Its three actions are to review, record and share what the plugin has learned from the user's real work. The skill's description refers to the plugin as AA Code CE. Four kinds of knowledge are named:

- the errors that the plugin hit, with their true causes
- API behaviors that it confirmed
- node shapes that it confirmed
- platform quirks that it confirmed

*Hooks.* A hook runs at a particular event, and the plugin includes four of them.

| Hook | When it runs |
|---|---|
| PreToolUse | Before a tool call |
| SessionStart | When a session starts |
| Stop | When Claude finishes responding |
| UserPromptSubmit | When a prompt is submitted |

Taken together, the four events span the opening of a session, the submission of a prompt, the moment ahead of a tool call and the end of Claude's response.